An invoice-extraction service built on the Claude API gets some totals and dates wrong. Its developer has a scored test suite, or eval, but after each run he stares at the number and is unsure what comes next.

The `/claude-api hillclimb` workflow gives him a loop to follow, called hill-climbing on an eval:

1. Run the eval.
2. Read the failures.
3. Change something in the codebase.
4. Run the eval again.
5. Repeat until the score stops moving or the budget runs out.

For the invoice service, one round might mean reading the cases where a due date was misread, making a change aimed at that problem, and rerunning the same eval to see the effect. The loop has two natural ending conditions: a score that has flattened, or a spent budget. The number of rounds and the actual moment to stop remain his call.